**Q: I assume that in Zoom's React SDK the only way to get at my own user is to search the full participant list for my ID. True?**

No, `@zoom/videosdk-react` has a dedicated hook for it. `useMyself()` returns the local user in the current session, so you don't have to pick yourself out of the array that `useSessionUsers()` returns. The example in the Zoom plugin's React Hooks reference reads two fields from the result, `userName` and `bVideoOn`:

```tsx
const myself = useMyself();

return (
  <div>
    {myself.userName} - {myself.bVideoOn ? 'Video On' : 'Video Off'}
  </div>
);
```

Note the field name: this example uses `userName` for the local user, while the reference's `useSessionUsers()` example labels participants with `displayName`.